Approach A, the structure-based method in the pdf skill's FORMS.md (anthropics/skills repository), handles checkboxes on non-fillable PDF forms without any offset arithmetic. The checkbox rectangle that structure extraction recorded in `form_structure.json` is used directly as the entry box, the area where the mark is placed. Its four coordinates are copied into the field's `entry_bounding_box` in the order x0, top, x1, bottom:

```
entry_bounding_box = [checkbox.x0, checkbox.top, checkbox.x1, checkbox.bottom]
```